The Workflow tool's description, in Anthropic's Python orchestration mode example for the Claude API, holds the heavyweight rules for fanning tasks out to parallel subagents: the opt-in rule, standing consent while the mode is on, granularity guidance and quality patterns. The mode reminders, sent as mid-conversation system messages on supporting models and platforms, stay brief on purpose. They flip the mode and point back to the tool, as the refresher shows:

```python
MODE_REFRESH = "Orchestration mode is still on. Use the Workflow tool; see its standing consent section."
```